**Q: I thought Claude Desktop only asked users to restart when config came from our bootstrap endpoint. I changed a Windows policy registry value and people got a restart prompt. Expected?**

Yes, on third-party (3P) deployments. Your understanding matches the older behavior, when only configuration changes served from a customer bootstrap endpoint prompted a restart. Claude Desktop v1.46388.1 (2026-09-04) added the prompt for device-managed configuration that changes while the app is running. That covers the managed plist, the Windows policy registry, and the Linux managed-settings file.

The prompt escalates to a required restart after the window set by `relaunchEnforcementHours`. The same release changed that key's default from 1 hour to 24 hours.